**Is it safe to mark `evaluation` as a required field in my event schema?**

Make it optional. On tool-use events in Claude Managed Agents (beta), `evaluation` normally names the permission policy behind the outcome, but it is absent in two cases.

The first is a call to a tool that isn't enabled in the session. The server denies it without evaluating any policy, so the event has `evaluated_permission: "deny"` and no `evaluation`.

The second is age: events recorded before `evaluation` was introduced omit it. For those older events, infer the policy from the outcome. An `evaluated_permission` of `"allow"` should be read as the `always_allow` policy, and a value of `"ask"` should be read as `always_ask`.